**The nightly-synced list of installable community Claude plugins**

Each night, a list of the community plugins that can be installed is synced from Anthropic's internal review pipeline to GitHub. The list lives in `.claude-plugin/marketplace.json`. Because the repository holding that file only mirrors the community plugin marketplace, it is read-only. Its name is anthropics/claude-plugins-community, and its README now marks it as deprecated, with archiving and deletion to follow.